A legal assistant at a publishing house knows what the company wants to say in contesting a removed excerpt but not how to lay the letter out or whom to address. The takedown skill in the ip-legal plugin of Anthropic's claude-for-legal repository sets a structure for the DMCA counter-notice that `/ip-legal:takedown --counter` drafts.

The letter opens with the subscriber's address block and the date. The recipient is the service provider's designated DMCA agent, the same agent that received the original takedown. The subject line reads:

```
Re: Counter-Notification pursuant to 17 U.S.C. §512(g)
```

Next come the four statutory elements, numbered or clearly set apart: signature, identification of the removed material and its prior location, the good-faith statement under penalty of perjury, and contact details with jurisdiction consent and acceptance of service. A signature line closes the letter.